Kwame has inherited a product team's area in Confluence Cloud from a colleague who moved departments, and he wants a list of who was allowed to do what there.

That area is a space, and the v2 REST API returns its permission grants. The endpoint reference in the confluence-api skill, part of Anthropic's claude-tag-plugins repository, gives the call:

```
GET /api/v2/spaces/{id}/permissions
```

Every result has this shape:

```
{principal:{type,id},operation:{key,targetType}}
```

The `principal` object, with its `type` and `id`, identifies the holder of the grant, and the `operation` object, with its `key` and `targetType`, describes what was granted. Because this is a v2 call, `{id}` is the space's numeric ID and not a key such as `ENG`; Kwame can look the number up via `?keys=ENG`. Granting and revoking permissions use separate v1 endpoints.